**Which folders can a web agent upload from?**

A furniture maker has Claude post product photos to an online marketplace and fetch sales reports from it. The developer wants uploads drawn from a chosen photos folder, and wants a say in whether the paths of downloads are exposed. His first idea was to spell the folder rules out in the prompt.

The browser toolset, in beta in Anthropic's Python and TypeScript SDKs, has a constructor option for this. `file_policy` in Python, or `filePolicy` in TypeScript, sets the upload roots and the download path exposure. It is supplied when the browser instance is built and stays fixed afterward.

The option belongs to the browser class only. If the workshop adds a computer toolset for its desktop design software, that class won't take `file_policy`. Its options are limited to `configs`, `confirm` and `tool_configs` (TypeScript: `toolConfigs`).